A change that makes a Claude agent finish its task sooner can still make the first word arrive later. In the November 2, 2026 Claude latency optimization cookbook, one loop change lowered median task time in all eight model settings while pushing back the 90th-percentile first token in each. Haiku 5.5 at high effort went from 0.82s to 3.39s, Sonnet 5.5 at high from 0.71s to 1.69s, and Opus 5.5 at low with fast mode from 0.65s to 0.92s. That change was prefetch, which suits a chat agent judged on total time more than a phone line judged on first-token delay.